**One file or two for a sandbox's OAuth configuration?**

*I was going to put the token and auth type together in one JSON file under `configs`.*

Split them. A Linked billing sandbox (Claude Platform OAuth beta) uses a configuration directory with `configs` and `credentials` side by side. The profile, `configs/customer.json`, declares the authentication type and must have no `client_id`:

```json
{
  "version": "1.0",
  "authentication": {
    "type": "user_oauth"
  }
}
```

The customer's access token lives in `credentials/customer.json`:

```json
{
  "type": "oauth_token",
  "access_token": "sk-ant-oat01-...",
  "expires_at": 1793635200
}
```

Fill `expires_at` with the moment that the access token expires, in Unix seconds. Neither file holds the refresh token, which stays in your back end.